One unusual peer can distort an average multiple, so values typically more than 2 standard deviations out are dropped, and the median is worth considering in place of the mean because extreme values move it less. Peers that resemble the target more closely can be given greater weight, and gaps in growth, margins and risk call for further adjustment. Anthropic's initiating-coverage skill recommends these steps in `valuation-methodologies.md` (anthropics/financial-services repository) for analyzing and selecting multiples from a comparable company table in trading comps analysis.